Anthropic's Code Modernization Playbook says modern architectures improve system resilience by isolating potential failures, so that an issue in one service no longer cascades through the entire system. It names three patterns that keep services available when individual components fail: circuit breakers, retry logic and graceful degradation. The playbook describes the result as a change from brittle systems, which need complete downtime for updates, to "antifragile" systems that grow stronger through controlled failure and continuous improvement.